Two teams at a game studio share one LLM gateway that forwards to Amazon Bedrock. Tomás, who maintains it, notices in the logs that the engine team's Claude Code requests carry more capabilities than the tools team's requests, even though both end up at the same provider.

The difference comes from the API format each client speaks. When Claude Code speaks the Amazon Bedrock format or the format of Google Cloud's Agent Platform (formerly Vertex AI), it sends only the subset of its capabilities that those providers accept. When it speaks the Anthropic Messages format, it sends the full set, even if the gateway forwards to an Amazon Bedrock or Agent Platform upstream.

The engine team set `ANTHROPIC_BASE_URL`, which selects Anthropic Messages. For their traffic, Tomás's gateway has to bridge the gap between the full set and what Bedrock accepts.